**Worked example: a Monday of handoffs at Slack**

Anthropic's article on Slack's human-agent teams describes the core rhythm of such a team as a cycle of handoffs. Agents powered by Claude in Slack do the production work of drafting, summarizing, monitoring and preparing. A person receives the results, reviews, decides and redirects, and then returns the work so that agents can carry out the next step. The start of the week for Jaime DeLanghe, Slack's Chief Product Officer, illustrates the cycle.

*The agents' turn.* "It’s Monday morning, and I’ve just had my daily briefing that an agent has built for me," DeLanghe says. Four more items are waiting for her:

- A recap covers the previous week's product workshops, with escalations flagged.
- A report gathers AI developments from across the web.
- Briefings prepare her for the day's meetings.
- A stale bio is there too, which she had handed to an agent to rewrite.

*The human's turn.* Each loop ends with a person reviewing and making decisions based on what the agent did. The article advises anchoring work in a shared channel, where humans and agents triage it together and humans lead on prioritization.

*The hand-back.* A lightweight signal can be enough. In DeLanghe's channel, an emoji reaction adds an item to the list, and an agent picks up the task.

The article names recaps, escalations, meeting prep and web roundups as good tasks for agents to drive under human review. DeLanghe frames work with a fleet of specialized Claude agents in social terms instead of technical ones: "I like to think that agents are kind of like coworkers." Like human teammates with roles and responsibilities, agents should have clear goals and focus areas.